# Questions and answers: MCP, schemas and new models in the Anthropic Go SDK

**Can an MCP tool return an image?**
Yes, since version 2.25.0 (2026-12-18) of the Anthropic Go SDK, which added images in Model Context Protocol (MCP) tool results. Send `mcp-client-2026-11-21` and stop sending earlier MCP beta headers.

**Does that affect a program whose code expects only text?**
It does for beta callers. Items in `mcp_tool_result` content became text or image blocks in the beta types, and code that assumes text has to look at the type of each item.

**Which MCP-related error codes appeared in December 2026?**
Version 2.22.0 (2026-12-14) added `mcp_server_name_invalid`, and 2.25.0 added `organization_mcp_servers_disabled`.

**What else was added to the error codes?**
Version 2.25.0 also brought `organization_media_urls_disabled` and `schema_compilation_rate_limit_exceeded`. Version 2.26.0 (2026-12-21) added `cmek_not_approved` to message creation.

**Is `schema_enforcement_failed` one of those error codes?**
No. It is a stop reason, a value that says why a response ended, and it arrived in 2.26.0. The two schema names are easy to confuse: `schema_compilation_rate_limit_exceeded` is an error code, whereas `schema_enforcement_failed` is a stop reason. Version 2.27.0 (2026-12-22) added the latter to the beta `stop_details` types as well.

**Which release introduced the 5.6 model names?**
Version 2.26.0 added `claude-opus-5-6` and `claude-sonnet-5-6`, along with thinking titles as a beta feature.